**Q: HSR and CFIUS: I assume those get sent to the closing checklist too?**

Yes. In Anthropic's claude-for-legal corporate-legal plugin, the diligence-issue-extraction skill treats regulatory filings and approvals as one of the kinds of pre-closing action that it hands to the closing-checklist skill. It names HSR, CFIUS, foreign-investment review and sector-specific approvals flagged during extraction, meaning while Claude is pulling issues from the data room documents. The underlying rule is that any finding implying a discrete pre-closing action becomes a checklist item, whether or not it is labeled a consent.